# Reference: rewriting `managedMcpServers` entries for Claude Desktop

`managedMcpServers` is the managed-configuration key whose entries define the MCP connectors an administrator delivers to Claude Desktop. Version 1.40609.0 (2026-08-27) deprecated several forms inside those entries, accepting them until October 7, 2026, 12:00 PM Pacific Time.

| Old form | Replacement |
|---|---|
| `scopes` list | `scope` |
| `transport: "builtin"` | remove it |
| `source` | remove it |
| `authorityHost` | `azureCloud: "us-gov-high"` for a GCC High tenant |
| `oauth` as a number or string | `true` or an `oauth` object |
| `oauth.scopes`, or `oauth.scope` as a list | `oauth.scope` as one space-separated string |
| no `transport` on an entry that is not a built-in server | add `transport: "http"`, `"sse"` or `"stdio"` |

A built-in Microsoft 365 or GitHub entry takes no `transport`. The built-in GitHub MCP preset also lost its Beta label in this release.

After the cut-off, an invalid entry makes that connector unavailable until it is rewritten. An unreadable `managedMcpServers` value was handled restrictively as well: from this release, Code sessions stayed restricted to managed MCP servers, where an unreadable value had previously been ignored. A tool-permission value the app did not recognize was reported as a configuration error and applied at the most restrictive setting.

The release also gave users a view of MCP servers in local Code sessions. Typing `/mcp` listed the servers from `.mcp.json`, `~/.claude.json`, plugins and claude.ai connectors with live status, next to Connect, Reconnect and Re-authenticate actions.